**Making Claude Code speak a cloud provider's format to a gateway**

A developer may want Claude Code to send a gateway the model IDs, request fields, and defaults of Amazon Bedrock or Google Cloud's Agent Platform. Two environment variables accomplish that: one switches on the provider and the other holds the gateway's address. For Agent Platform they look like this:

```bash
export CLAUDE_CODE_USE_VERTEX=1
export ANTHROPIC_VERTEX_BASE_URL=https://gateway.example.com
```

The Amazon Bedrock equivalents are `CLAUDE_CODE_USE_BEDROCK=1` and `ANTHROPIC_BEDROCK_BASE_URL`.